# Change review: narrowing the Microsoft 365 connector

An administrator proposed three changes to the Claude Desktop Microsoft 365 connector, configured on the **Microsoft 365** card of the Claude for Government Config page. The reviewer's comments follow.

**Proposal 1: "A pilot group uses Claude only for scheduling, so clear `Mail.Read` under Access."**

Changes requested. **Access** sets what Claude Desktop requests at sign-in, but Microsoft Entra hands over every permission approved for the application even when it wasn't requested. Mail therefore stays readable. `Mail.Read` also isn't alone: `Mail.Read.Shared` reads the member's mail along with mail in mailboxes shared with them, and `Mail.ReadWrite` reads mail too. Either revoke every permission that reads mail or give this group less read access. For scheduling, keep `Calendars.Read` for the member's events and `Calendars.Read.Shared` for shared calendars and finding free meeting times.

**Proposal 2: "Only the scheduling group should change calendar events, so set the card at that group's scope and select `Calendars.ReadWrite` there."**

Approved. Writing behaves differently from reading, since Claude Desktop offers a write action only when its permission is selected under **Access**. Setting the card at the group scope on the Config page is how groups get different write permissions. The permission must also be approved on the Entra app registration.

**Proposal 3: "When the pilot ends, blank Client ID on the group's card to switch the connector off."**

Changes requested. Turning the connector off takes clearing **Tenant ID** and **Client ID** together and saving, and doing so at each level where the card is set. Tell members about the timing: anyone with Claude Desktop already open keeps the connector until the app relaunches.